Besides its overall conclusion on a compliance review case, an organization can record what it decided about specific messages that Anthropic flagged. Doing so is optional, and partial coverage is allowed, so some messages of the case can be left without a conclusion of their own. A given `item_id` may be listed only once. These message-level conclusions go in the `verdicts` array of `POST /v1/compliance/review/cases/{case_id}/respond`, the Claude API's beta Respond to Review Case endpoint.

```json
{
  "determination": "violation",
  "policy_categories": ["io"],
  "verdicts": [
    {"item_id": "item_id", "determination": "violation"}
  ]
}
```